When a pricing-calculation prompt for Claude 4.6 or a later model (or Claude Haiku 4.5) yields weak reasoning, a longer step-by-step plan is often the wrong repair. Claude frequently reasons better than a hand-written procedure would dictate, so a broad instruction such as "think thoroughly" tends to do more. To influence the approach inside Claude's thinking blocks, show a few solved calculations, each giving the problem, the method and the expected answer. These two techniques are known as general instructions and multishot worked examples.